Automatic Code Reviews should keep running after a GitHub repository adopts Claude Approvals, both while the policy only shows its decisions (observe mode) and once it is enforced. The way to keep them is to leave `claude/code_review` in a rule of `.claude/approvals.yml` that matches the files to be reviewed. Each starter policy includes the name; "Let Claude approve when Code Review passes" uses it in an override on a rule with `paths: ["**"]`:

```yaml
    override:
      - { if: "claude/code_review = pass", verdict: { claude: approves, seats: 1 } }
```